**C3 Framework versus state standard in `k12-lesson-plan-creation`**

The social studies reference of the `k12-lesson-plan-creation` skill, in the repository anthropics/k12-teacher-skills, gives the C3 Framework and the state standard separate roles.

| | C3 Framework | State standard |
|---|---|---|
| Role | Inquiry design framework | Origin of content scope and the verbatim standard |
| Used for | Inquiry arc, sourcing, argumentation, civic action | Deciding what the lesson covers |
| In "At a glance" | Inquiry focus in plain words | Quoted verbatim in a `special` callout |

C3 contributes an arc that moves from developing compelling and supporting questions, through applying concepts and tools from civics, economics, geography and history, to evaluating sources and using evidence, and finally to communicating conclusions and taking informed action. None of this can stand in for a standard. The reference forbids substituting a C3 dimension or indicator, and it forbids falling back to C3 even when no state standard is available.

Because standards in this subject differ by state, the state is a required input, and Claude is told to ask for it when it is not named or inferrable. Grade band and topic are also requested if missing, while a compelling question and a specific standard or focus skill are optional. If the Learning Commons Knowledge Graph is connected, grounding follows the Social Studies part of `references/learning-commons-kg.md`; otherwise Claude proceeds from best knowledge and adds a disclaimer footer.

Both appear in "At a glance", the opening part of the plan, beside grade band, time, materials and a one-line arc of phases with minutes. A C3 focus line might read "C3: evaluating sources and using evidence". The callout is the one verbatim quote of the standard, which elsewhere goes by code plus a short gist.